**A small OAuth-protected MCP server to start from**

Suppose you want a minimal Model Context Protocol (MCP) server that listens at `http://localhost:3000/mcp`, accepts RS256-signed JWT access tokens, and demands the `mcp:tools` scope before a request goes through. That is the setup shared by the MCP authorization examples for protocol version 2026-07-28. What sits behind the token check is only one tool, `add`, which the TypeScript version describes as "Add two numbers together". The TypeScript, Python and C# versions use the same URL, the same required scope and the same signing algorithm.